A proposed group structure for Claude Enterprise depends on directory groups, so the Owner brings both the proposal and the list of directory groups behind it to the people who can judge them. Those people are whoever runs the identity provider (for example Okta, Microsoft Entra ID or Google Workspace) and whoever understands what the directory is able to express, with IT operations as one example. Together with the Owner, they make the decision on organizations and groups, known as Structure & Identity.